**It's my own tool, so every call to it can be async?**

*I wrote the tool and its schema myself. I assumed any call to it qualifies for `status: "running"`, no matter how the call came about.*

Being a custom tool is required for async tools on the Messages API (Claude Opus 4.8 and newer), but it isn't sufficient. Two situations disqualify a call even so.

The first is programmatic tool calling. When Claude's code made the call, that call can't be answered with a running result.

The second is a missing definition. A call can be async only if the request defines its tool, so a call to a tool that the request no longer defines is excluded.

Separately, a call whose result has `tool_reference` blocks can't be async either.